**A limit on distinct tools in a `compaction` block (Claude Messages API)**

A `compaction` block in the Claude Messages API can record only so many distinct tools. When the number of different tools that a conversation references is greater than the block can record, the request is rejected with HTTP 400. The error's `details` object carries the code that names this case:

```json
{"error_code": "compaction_too_many_tool_references"}
```